**Setting the standard once**

Reviewing only the decisions that matter, and leaving routine cases to Claude, starts with a person defining the standard a single time. That person's effort then goes into choosing goals and directing larger projects instead of giving instructions for each task. This division of labor describes how roles shift when an ongoing job has been handed to Claude in Claude Tag.